**Preserved thinking in Claude Desktop on 3P**

Preserved thinking is a model feature under which the provider ties every thinking block Claude produces to the `system`, `tools`, and `messages` content that preceded it. It matters for Claude Desktop on 3P because sessions in the Claude and Code tabs, which run on Claude Code and send requests through your LLM gateway, include earlier turns' thinking blocks in later requests. If the content those blocks were tied to has changed in the meantime, the provider can reject the request. The binding applies on models that have preserved thinking.